A catering planner's admin screen lists the instruction bundles that staff have uploaded for Claude, and one entry shows as `menu-costing`. The developer would prefer a readable label such as "Menu Costing (Weddings)" and has begun writing a check to stop two uploads from sharing a label.

On the Claude API these bundles are custom Agent Skills, folders built around a `SKILL.md` file, and the label is the `display_name` supplied when a Skill is created. The field is optional. If it is left out, the value derives from the `name` in `SKILL.md`, which explains the hyphenated entry. An explicit `display_name` may run up to 255 characters. It does not have to be unique within the workspace, so the API doesn't require the duplicate check. Because two Skills can carry the same label, the app should refer to each one by its Skill ID.